On a borrowed laptop, Amara opens Claude Code in the browser to fix a broken page before a demo. She wants quicker answers for this one job without changing how her later sessions behave.

Fast mode fits: it runs a supported model, such as Opus 5.5, at lower latency for a higher per-token price. In a cloud session, whose environment needs Claude Code v2.1.271 or later, she types:

```
/fast on
```

It stays on for that session only and isn't saved as her default.

At claude.ai/code she has a second route. The model menu on the message box includes a switch that turns fast mode on and off. That switch appears only when her plan includes fast mode and the selected model supports it, so a missing switch means that one of those two conditions isn't met.